**A branch office laptop picks the wrong proxy for task commands**

A retailer's PAC (proxy auto-configuration) script chooses a proxy by client subnet, so each branch uses its nearest one. Sofia finds that her Windows laptop gets the branch proxy, while `npm` commands that Claude Desktop on 3P (third-party) runs in tasks get a different answer.

Those commands execute in the sandboxed shell, an isolated environment that, on macOS and Windows, evaluates its copy of the script per request itself. Inside the sandbox, `myIpAddress()` returns the sandbox's internal address, not the device's. A script that tests the client subnet can therefore give the shell a different answer than it gives the device.

Pinning the same script with the `egressProxyPacUrl` managed configuration key does not change this, because it applies to both the OS's script and a pinned one. Sofia's network team reviews what the script returns when the address matches no branch subnet.